When the voice assistant that combines ElevenLabs speech processing with Claude responses cannot play audio, missing system software is the cause its troubleshooting guide addresses. A developer installs PortAudio and FFmpeg on the machine and, only after that, runs the Python install again:

```bash
pip install -r requirements.txt
```

The same procedure answers errors like `ImportError: PortAudio library not found`. This guidance appears under "Dependency Issues" in the README of the ElevenLabs <> Claude cookbook in Anthropic's claude-cookbooks repository on GitHub.